`tsp:read` is a classic Zoom OAuth scope in the TSP category, described as "View your TSP account info". It covers two APIs, "List user's TSP accounts" and "Get a user's TSP account". Its counterpart `tsp:read:admin`, described as "View TSP info", covers those two and adds a third, "Get account's TSP information". These mappings come from the classic scopes reference in the Zoom plugin of Anthropic's knowledge-work-plugins repository.